An infrastructure administrator has just joined a travel-booking company. She wants to learn which outside identity providers have been registered so that the company's workloads can authenticate for the Claude API, and the only record is an outdated wiki page.

Each such registration is an OIDC federation issuer. Creating an issuer registers an external identity provider that federation rules can trust for workload authentication. The Claude Compliance API activity feed logs the issuer lifecycle as `platform_federation_issuer_created`, `platform_federation_issuer_updated` and `platform_federation_issuer_archived`.

She starts with the creations:

```http
GET /v1/compliance/activities?activity_types[]=platform_federation_issuer_created
```

Because `activity_types[]` is an array, she can also request the updated and archived types. It cannot be used together with `exclude_activity_types[]`.